**Reviewing a pull request that adds Claude's bash tool. The definition is only `{"type": "bash_20250124", "name": "bash"}`. That looks unfinished to me. Did the author forget the schema?**

Nothing is missing. On the Claude API, a bash tool definition has two required fields, `type` and `name`, and the pull request supplies both. The `name` value must be exactly `bash`, so don't let anyone rename it to match house style.

The bash tool is schema-less: you provide no `input_schema`, because the description of its inputs is built into Claude's model and can't be modified. Claude already knows the two input fields it can set, `command` for the bash command to run and `restart` for restarting the session.